Midway through a session, a genealogy research assistant finds that its family-history summaries are being cut short, and the developer wants a larger output limit from then on without rebuilding the conversation.

The app uses the SDK helper for message threads, a Claude API beta (header `message-threads-2026-08-12`) where the server keeps the conversation and later turns send only new messages. The helper's update method makes no request; the new values apply to every turn that follows.

- Python, TypeScript, Ruby: `thread.update(...)`
- C#: `thread.Update(p => p with { ... })`
- Go: `thread.Params.MaxTokens = ...`
- Java: `thread.update(b -> ...)`
- PHP: `$thread->update([...])`

Not everything can be changed this way. After the thread has a response, the helper refuses a turn that alters `system` or `tools`. The API also rejects a change to any fixed field, meaning one whose value is stored with the thread, with the 400 error `thread_fingerprint_mismatch`.